**Who decides the API version when there's no Anthropic SDK in my stack?**

*We hit Bedrock's `InvokeModel` for Claude with AWS's own SDK and nothing else.*

You do. When you call `InvokeModel` on Amazon Bedrock through an AWS SDK such as Boto3, the `anthropic_version` field in the request body is something you write yourself.

You may have seen the warning that the latest Anthropic SDK sends API version `2026-10-21` by default, and that Claude models numbered 4.6 or lower don't support it on Bedrock and can return a 400 error. That default belongs to the Anthropic SDK and doesn't apply to your AWS SDK requests. Those models still don't support `2026-10-21` on Bedrock, so don't send that version to them yourself.